**Q: I'm new to this. Can Claude Desktop run an SSH session on a Windows machine, and what do I need on that side?**

Yes. A Claude Desktop SSH session runs Claude Code on a remote machine, and that machine can run Windows. Use Microsoft's OpenSSH Server on it. The shell that the SSH server starts can be `cmd.exe`, Windows PowerShell 5.1, or Git Bash.

One difference from a Linux or macOS remote machine deserves attention before you start: Claude Code runs on native Windows there, where it runs commands unsandboxed. Also check the Windows machine after a session ends, because programs that Claude Code started can keep running and Desktop's helper program in `~/.claude/remote/` doesn't stop on its own.